To crop figures out of research papers, a literature-review tool asks Claude for bounding boxes. Its screenshots are already protected by `"transformations": {"oversized_image": "error"}`, which makes the Claude API reject an image it would resize, and the developer wants the same guard on uploaded PDFs.

The `document` block doesn't accept `transformations`. PDF pages are rasterized (turned into images) server-side at dimensions you don't control, so returned coordinates can't be reliably mapped back onto the page. Rasterize the pages yourself, resize them to fit the model's limits, and send them as image blocks:

```json
{
  "type": "image",
  "source": { "type": "base64", "media_type": "image/png", "data": "..." },
  "transformations": { "oversized_image": "error" }
}
```

An image block nested inside a document's content accepts the field like any other image block.